**A conversation about a progress screen that goes blank on reload**

Two engineers are building a screen for sessions in Claude Managed Agents (beta).

**Ines:** Text trickles in while I watch, but when I rebuild the screen from the session's event history, those fragments are gone.

**Tomas:** They are event deltas, which are previews that exist only on the stream. The server never writes them to history, so a reload can't recover them.

**Ines:** And why does my second connection, the per-thread one, show no fragments at all?

**Tomas:** Deltas go only to stream connections that opt in with the `event_deltas` parameter. Session-level and per-thread streams both support it. From the CLI the flag is `--event-delta`, and with curl it is `event_deltas[]`.

**Ines:** How do I tell which fragments belong together?

**Tomas:** `event_start` says that a previewed event has begun generating and gives the `type` and `id` of the upcoming event. Each `event_delta` then brings incremental content and points at its event through `event_id`. Those two are the only delta types.

**Ines:** The screen also looks frozen while the agent's outcome, the goal it works toward, is being evaluated.

**Tomas:** Use the span events for that. Show an indicator at `span.outcome_evaluation_start` and keep it alive with the `span.outcome_evaluation_ongoing` heartbeat.

**Ines:** Then `span.outcome_evaluation_end` means finished?

**Tomas:** It means that one cycle completed. With `needs_revision`, expect another. Mark the evaluation finished only on `satisfied`, `max_iterations_reached`, `failed` or `interrupted`.